The trivago MCP server, offered through the Trivago listing in the Claude marketplace, lets users search for hotels and other accommodations. A search is based on travel dates and a location. The location can be as broad as a country or a city, or as narrow as a specific venue, a landmark or another point of interest.